**Can text from a customer really steer my agent into leaking data?**

*Our helpdesk agent runs on self-hosted Claude Managed Agents and reads incoming tickets. I thought an approved tool call was a safe tool call.*

Approval and safety are different things. Suppose a support ticket tells the agent to send your customer list to an outside address. If your permission policies, which decide each tool call before it runs, allow that call, nothing stops the agent.

Risk detection on a self-hosted Claude Managed Agents server reports this kind of behavior. Claude reviews sessions daily and checks a number of risk categories, among them sandbox escape, credential misuse, data exfiltration, and prompt injection. Claude can miss risky behavior or flag a session by mistake, so keep your other controls in place.